**Scaling a token-refresh service from one process to several replicas**

Adding replicas to a service that refreshes Linked billing customer tokens (Claude Platform OAuth, in beta) removes a protection that a single process had. Each customer's load, refresh and save steps are meant to run under one lock, and a lock in one process's memory doesn't reach the others. Such a deployment needs a lock shared by every replica, which Anthropic's Python sample leaves for you to provide. The sample's own in-process version is a `threading.Lock` for each connection ID, created on first use:

```python
connection_locks: defaultdict[str, threading.Lock] = defaultdict(threading.Lock)
```